**Two Case Studies: A Figma Plugin and a Phone Tree**

In "How Anthropic teams use Claude Code" (July 24, 2025), Anthropic stated that agentic coding tools such as Claude Code help teams build custom automation that would traditionally require dedicated developer resources or expensive software. Two tools from that article show what such automation looked like inside the company.

**Case 1: ad variations in Figma**

*Who built it:* Anthropic's Growth Marketing team.

*The task:* Producing variations of an ad had meant hours of copy-pasting.

*The tool:* The team developed a Figma plugin that identified frames and then swapped headlines and descriptions programmatically, generating as many as 100 ad variations.

*The reported outcome:* A batch of ads took half a second.

**Case 2: finding a lawyer**

*Who built it:* Anthropic's Legal team.

*The task:* Team members needed to reach the right lawyer at Anthropic.

*The tool:* The team created "phone tree" systems, in prototype form, to help make that connection.

*The reported outcome:* Anthropic gave no time figure for this case. It cited the prototypes as showing how departments could produce custom tools without traditional development resources.

**Anthropic's reading of the cases**

Both tools addressed something people were already trying to do, which fits the pattern Anthropic named across its interviews: Claude Code works best when teams focus on the human workflows it can augment. Anthropic added that its most successful teams approached Claude Code as a thought partner rather than a code generator. It listed their habits as exploring possibilities, prototyping rapidly, and sharing discoveries among technical and non-technical users.